A permanent end at the next turn awaits any session that is too big for the limits of the release that self-hosted Claude Managed Agents rolls back to. To guard against it, give the old server the memory limit that the server has now: Docker Compose takes it on the server's service in the old `docker-compose.yml`, and Kubernetes takes it in `server.resources.limits.memory`. Raised session size values need copying as well, namely `limits.max_event_read_bytes` and `limits.max_model_request_bytes`. Leave both out when the target is 0.16.x or earlier, since either one prevents startup.